Mei, a technical writer, has been jotting times on a sticky note to learn which parts of the day she leans on Claude most. She has a usage-based seat on a Claude Enterprise plan, so the note is unnecessary.

Settings > Usage, on the web or in Claude Desktop, includes an hourly view of when she used Claude this week. If she also used Claude last week, it shows how the two weeks compare.

Two things can explain a gap. Recent usage can take a few hours to appear in the hourly view, so this morning's drafting session may not be there yet. If the view is missing entirely, her organization may have turned off Member analytics, the organization-wide setting that controls whether members see the hourly view and usage breakdowns.